The script that Hana maintains for her finance team reads the first row of each day's token report. It crashed on a public holiday, and after a colleague added a breakdown by model it began under-reporting. Both symptoms come from the shape of `results` in the legacy endpoint `GET /v1/organizations/analytics/usage_report`, available on a Claude Enterprise plan with a `read:analytics` API key.

Each time bucket's `results` array is empty when the bucket has no data. It holds a single combined row when `group_by[]` is omitted, and one row per group when `group_by[]` is set. A bucket reports at most its top 100 groups, with no remainder row. Hana should loop over `results`, allow for an empty list, and omit `group_by[]` when she wants one total per bucket. New integrations belong on `GET /v1/organizations/analytics/usage`.